Output preference, a field in the `## Business context` profile of the `smb-onboard` skill in Anthropic's Small Business plugin, takes one of six values: "visual artifacts" (the default), "docx", "md", "notion", "canva" or "best for skill". Two values bring a further field. With "notion", the Notion destination (a parent page or database) is asked once, the first time a skill needs it. With "canva", the Canva brand kit (name and id, or "none") is asked once, by brand-style Step 4 or the first time a skill needs it.